The `disabled_reason` of a Claude Managed Agents webhook endpoint takes one of three values after an auto-disable, one per trigger:

- `auto-disabled: endpoint URL returned a redirect (3xx)` for a `3xx` response
- `auto-disabled: endpoint URL resolved to an invalid address` for a non-public IP at connect time
- `auto-disabled after sustained delivery failures` for continuous failure over a sustained period

All three are reversible from the Console. Turning the endpoint back on does not replay events that were emitted while it was disabled.